**Connector file counts: start date and null cases**

`connector_file_download_count` and `connector_file_upload_count`, the per-user counts of completed connector file transfers in `GET /v1/organizations/analytics/users` (Claude Enterprise plan, `read:analytics` scope), are counted from 2026-12-14. A date range that starts earlier covers only the days since then. Both fields are null in four cases: the organization has a customer-managed encryption key, the row is filtered by project, no covered day was measured, or the value cannot be read for the request.